Thinking summaries streamed from the Claude API, requested by setting `display` to `"summarized"` in the `thinking` parameter, do not necessarily flow at an even pace. Claude's thinking can be delivered in large chunks, with gaps between one chunk and the next. A loop printing `thinking_delta` events, the events that carry the summary, may therefore stop and start. Such pauses are expected behavior.